**`node_sizes` and `node_colors` in the graph plot**

`node_sizes` and `node_colors` are the two lists that the Claude Cookbook knowledge graph guide computes in Python before drawing its NetworkX graph `G`. Size grows with degree, the number of edges on a node, so the hubs that tie the corpus together stand out. Color comes from the entity type through the `COLOR` dict. A plot dominated by one color indicates a narrow corpus, while a good mix shows that the extractor is finding people, places and things.

```python
COLOR = {
    "PERSON": "#4e79a7",
    "ORGANIZATION": "#f28e2c",
    "LOCATION": "#76b7b2",
    "EVENT": "#e15759",
    "ARTIFACT": "#af7aa1",
}
node_colors = [COLOR[G.nodes[n]["type"]] for n in G.nodes]
node_sizes = [300 + 200 * G.degree(n) for n in G.nodes]
```